**1M, 500K or 200K tokens in Claude**

Up to 1M tokens on the newest models, and 500K or 200K tokens on others: these are the capacities available for a single chat on paid Claude plans, with the figure depending on the model chosen. A conversation can never fill the entire amount, because some of it is always reserved for Claude's reply, which leaves the maximum conversation slightly shorter. The capacity that these numbers describe is Claude's context window.